# How the cma-dispatcher sweep decides what to delete

`cma-dispatcher` runs once per CMA environment per Kubernetes namespace and gives each session its own sandbox pod through Kubernetes Agent Sandbox. Besides handing work items to pods, it runs a periodic sweep that removes claims it no longer needs to keep. Two rules drive the sweep.

**The ended-session rule.** At every sweep interval the dispatcher asks the API about the session behind each claim it manages. Exactly two answers cause a deletion, and the deletion takes a running pod with it: the session is `terminated`, or the API returns 404 `not_found_error` with the message `Session not found: <id>`. Every other answer leaves the claim in place. That includes a rejected key, an outage, and a 404 of any other kind, such as the error page of a proxy in front of the API or the API's reply to an organization that lacks the beta.

**The retention rule.** This rule applies when the dispatcher is started with `-retention-days N`:

```sh
cma-dispatcher serve -retention-days 14
```

A suspended claim is then deleted once its `anthropic.com/last-active` annotation is older than 14 days. A claim whose annotation is missing or cannot be parsed is never counted as old, so this rule does not remove it.

**The exemption.** A handoff is the process of getting a work item to the session's pod. While a session's handoff is in flight, neither rule touches that session. In addition, a handoff that resumes a suspended sandbox stamps `anthropic.com/last-active` first, before the resume.